**Deciding how far an approval reaches in VS Code**

Working in VS Code, freelance developer Chidi approves Claude's requests many times a day. Some approvals should last only for the afternoon's experiment, others belong to one client's project, and a few should reach his two collaborators. He has been approving first and moving entries between settings files afterwards.

The Claude Code extension for VS Code lets him choose at the moment of approval. Claude Code 2.1.3 (January 9, 2026) added a clickable destination selector for permission requests, the prompts in which Claude asks to be allowed an action. The selector set where the settings are saved, with four choices:

- this project
- all projects
- shared with team
- session only

When a request appears, Chidi clicks the selector. He picks session only for the experiment, this project for the client work and shared with team for his collaborators. This addition was specific to VS Code.